**Tagging Anthropic SDK spans with a conversation ID**

To mark requests as part of one conversation in OpenTelemetry traces, pass a conversation ID to the Anthropic SDK. The option is `conversation_id`, written `conversationId` in TypeScript, Java, and PHP, `ConversationId` in C#, and `option.WithOpenTelemetryConversationID()` in Go. If you pass nothing, the SDK falls back to the span's session thread ID, and spans without a thread get no value at all. On any SDK request span, from `anthropic.messages.create` to `anthropic.messages.count_tokens` and `anthropic.messages.batches.<method>`, the ID lands in `gen_ai.conversation.id`.